Eight codes are allowed for the status of a FHIR Observation: `registered`, `preliminary`, `final`, `amended`, `corrected`, `cancelled`, `entered-in-error` and `unknown`. The gender of a Patient is limited to `male`, `female`, `other` or `unknown`. Both lists, for Observation.status and Patient.gender, are among the value sets recorded in the fhir-developer-skill, the FHIR API guide in Anthropic's Claude for Healthcare plugin (repository anthropics/healthcare).